Stripe and Cisco both gave statements on Anthropic's Enterprise Frontier Safeguards (EFS). Stripe said EFS would let it use frontier models with added protection against misuse. It also said EFS would let it retain conversation logs in Stripe's AWS environment, with access and review governed by Stripe's security controls. Cisco's statement said that keeping enterprises in control of their data without abandoning frontier-model safety is critical to broader adoption of advanced AI in security-sensitive organizations.